A junior analyst formats a whole spreadsheet as currency to save time. The retailer's store count now reads $1,250, and a reviewer asks what the company bought for that amount.

The datapack-builder skill, in the Investment Banking plugin of Anthropic's financial-services GitHub repository, marks this point as a critical format note for the Operating Metrics tab of its Excel workbooks: "NO dollar signs on operational metrics. These are quantities, not currency." It tells Claude to show whole numbers with commas, so the store count is 1,250, not $1,250. Rates appear as percentages, such as 95.0%. Units are clearly specified, whether customers, employees, stores or square feet, so a reader knows what is being counted. Numbers are right-aligned. The skill's general rule for counted data gives the number format:

```
#,##0
```